Devon, a front-end developer, wants two small changes to a pricing page mockup: a badge nudged slightly left, and the third card in a row placed ahead of the second. Plain arrow keys only step him between elements.

In Claude Design those elements are layers, which sit inside an artboard on the canvas. To move the layer he's on, Devon holds Option (Alt on Windows) and presses an arrow key. The result depends on how the layer is placed.

A freely placed layer, like his badge, moves one pixel, or 10 with Shift also held.

A layer that's part of a row, column, or grid swaps places with its neighbor instead. Up or Left moves it earlier, and Down or Right moves it later, so Option+Left puts his third card in second position. The editor sends screen readers a short confirmation of the move.